A code reviewer on anthropics/healthcare gets a pull request that changes one tool's input definition and also changes which tools a reader agent may use. He asks the author what was run to check each half.

The contracts `verify` skill expects a separate check for each. Tool schemas on the healthcare plugin's documents server must be JSON Schema draft 2020-12, and `servers/documents/test/schema.test.ts` guards them against draft-07 output. After touching any tool's inputSchema, the author runs:

```
bun test
```

After changing agent tool lists, the author spawns a real agent:

```
claude --plugin-dir <plugin> -p "spawn subagent_type 'healthcare:documents-reader-cli' …" --allowedTools Agent
```

A real spawn matters because, by the skill's account, the API validates schemas when an agent spawns, and a bad one never shows up as a server error or in a plain `tools/list`.